BlackLine includes a capability headed "Govern AI with confidence" in its Claude Marketplace listing. It says teams can maintain visibility, oversight and control over AI-driven activities by two means: built-in governance, and human-in-the-loop processes, which keep people involved in the work. BlackLine presents these as supporting trust and accountability.